**Limiting the inference geos that a Claude API Workspace permits**

To restrict a new Workspace to particular inference geos, list them in an array built from the values `"global"` and `"us"`. To allow every geo, pass the plain string `"unrestricted"` or leave the setting out, which has the same effect. Either form goes in `data_residency.allowed_inference_geos` in the body of the beta Create Workspace request, `POST /v1/organizations/workspaces`.

```json
{
  "name": "US only",
  "data_residency": {
    "allowed_inference_geos": ["us"],
    "default_inference_geo": "us"
  }
}
```